**Must I add a brand-new credential every time an OAuth token changes, or can the one already in my Managed Agents vault be rotated?**

You can rotate the existing one. In the Ruby SDK for Claude Managed Agents (beta namespace), `client.beta.vaults.credentials.update` takes the new values, for example after a token refresh:

```ruby
client.beta.vaults.credentials.update(
  credential.id,
  vault_id: vault.id,
  auth: {
    type: "mcp_oauth",
    access_token: "xoxp-new-...",
    expires_at: "2026-05-15T00:00:00Z",
    refresh: {refresh_token: "xoxe-1-new-..."}
  }
)
```

Watch the argument order, because it differs from the create call. Here the credential's ID is the positional argument, and the vault (the store holding your MCP server credentials) is named with the keyword `vault_id:`. In `credentials.create`, the vault ID is the one passed positionally. The new refresh token goes inside the nested `refresh` hash.